**Q: The QuickDesign skill has a lot of files. I'm guessing Claude isn't meant to hold all of them in context at once?**

Your guess matches the design. The QuickDesign CLI skill says its cardinal rules are the only thing that should always be in active context, and Claude jumps to the relevant file when a specific request comes in. The files fall into four parts. `SKILL.md` holds the cardinal rules, the decision tree and navigation. The `references/` folder covers model-agnostic concepts, while `pipelines/` contains multi-step workflows such as `ugc-video.md`, the canonical multi-segment talking-avatar method. Per-model cards with gotchas and prompt skeletons are kept in `models/`.